Strategic guidance can reach a fast model in the middle of its generation instead of only before it starts. On April 9, 2026, the Claude API launched a beta built on that idea: a faster model, called the executor, was paired with a model of higher intelligence, called the advisor, that supplied the guidance. Requests needed the beta header `advisor-tool-2026-03-01`. The feature's name is the advisor tool.